**Tool descriptions and handles in a Python MCP server**

The tool description in a Python MCP (Model Context Protocol) server is the triple-quoted text inside each `@mcp.tool()` function. When tools use a handle, an ID that identifies a saved record across calls, the descriptions tell Claude which tool returns the handle and which tool takes it as an input. The function bodies are left out below.

```python
@mcp.tool()
def create_event(name: str) -> dict:
    """Start planning an event. Returns an event_id."""
    ...

@mcp.tool()
def add_room(event_id: str, room_id: int) -> str:
    """Book a room for an event. Needs the event_id from create_event."""
    ...
```

The first description marks `create_event` as the origin of `event_id`, and the second says `add_room` needs it.